Two kinds of organization have no access to Anthropic's endpoints for plugin inventory and management: a Claude Platform (Claude Console) organization, and any organization where HIPAA readiness is enabled. Access requires a Claude Enterprise plan, and no other plan qualifies. These availability rules apply to the Plugins API, the interface for uploading plugins, choosing served versions and controlling who can use them.